Showing your own feature and letting viewers compare is the suggested replacement for saying "[Competitor] can't do this". Dropping "only", or switching to "The first platform to..." when that is true, repairs "The only platform that does X", which fails as soon as anyone else does X. "Faster than Slack" can stay with defensible head-to-head data, or become a substantiated "faster than legacy chat tools". Anthropic's marketing-claims-review skill, in the product-legal plugin of claude-for-legal, gives these fixes for comparative claims, the category covering named or implied competitors, which it marks for heightened scrutiny.